Printing what Claude wrote involves three levels in the Anthropic Java SDK: the message, its content blocks, and the text block that a content block may hold. A program loops over the blocks, tests each one for text, and reads the text where it exists. This version uses `System.out.println`, which suits JDKs older than 25:

```java
Message message = client.messages().create(params);

message.content().forEach(contentBlock ->
    contentBlock.text().ifPresent(textBlock -> System.out.println(textBlock.text())));
```

The blocks come from `message.content()`, the test is `contentBlock.text().ifPresent(...)`, and the final value comes from `textBlock.text()`.